Claude can't currently draft, send, or forward an email that has an attachment, even when it is allowed to act in a work or school Microsoft account. It can draft, send, and organize other email, handle categories, inbox rules, and automatic replies, create, update, or delete calendar events and invite attendees, and create or update SharePoint and OneDrive files. In Teams it can start a new chat, send a chat message, and post or reply in a channel. These are the Microsoft 365 connector's write tools, which an admin must enable and which carry per-user limits.